**A progress note and the final outcome are both waiting to be sent**

Since your last message to the Claude Messages API, a background migration produced a progress line and then finished. Two blocks for that call can't share a message, so combine the texts with a line break into one. The newer output decides the `status`, which here is `completed`:

```json
{
  "type": "tool_result",
  "tool_use_id": "toolu_03",
  "content": "Job 9: 40 of 60 tables copied.\nJob 9 finished: all 60 tables copied.",
  "status": "completed"
}
```

Async tools apply this joining to late outputs only. The first running result that made the call async never absorbs a late output.